A developer at a furniture retailer, Tomasz, has been asked to send customers a text message when a delivery slot opens up, using the company's Zoom support system. He looks for the call to make and expects a family of endpoints to choose from. The Zoom Contact Center API's SMS tag has just one operation, so there is no choice to make within it.

```
POST /contact_center/sms
```

That request sends an SMS, and its operation ID is `contactCenterSMS`. With the base URL added, the address is `https://api.zoom.us/v2/contact_center/sms`. Tomasz finds the entry in the endpoint inventory shipped with the Zoom plugin in Anthropic's knowledge-work-plugins repository, which mirrors Zoom's official API Hub OpenAPI document. Scope names are defined per operation, so he confirms the exact ones on the API Hub operation page before writing the code.